**Worked example: a week of channel posts with Telegram Posts Skills - Automations.app**

Suppose that an editor runs a Telegram channel and has two things to publish this week: a set of photos with a document, and a collection of articles worth reading. The editor has added Telegram Posts Skills - Automations.app, a plugin from the Claude marketplace, and uses three of its Agent Skills.

*Planning.* The editor begins with `telegram-channel-group-post-brief`, the skill that plans or revises a message brief. A brief is the plan behind a post, and this one answers several questions. Is the message a channel broadcast or a group discussion? Who is its single audience? What are its purpose and format? Which participation or reading action is appropriate? Here the editor settles on a broadcast that subscribers are asked to read.

*The photos and document.* These go to `telegram-media-post-brief`, which prepares briefs for image, document, media-album and attachment posts. Its briefs deal with clear captions, the order of the assets, accessible context, rights, and safe attachment handling. For the editor, that covers which photo comes first, what the captions say, and how the attached document is handled.

*The articles.* The reading list suits `telegram-editorial-link-digest`. That skill creates a channel digest, a weekly roundup, a resource bundle or a news post, and the editor picks the weekly roundup. According to the plugin's listing, such posts come with accurate summaries, dates, clear sources and verified links.